**An `ENOENT` that points at the wrong thing on older versions**

On Claude Code releases earlier than v2.1.318, an `ENOENT` message naming a program file after `Session failed: spawn error:` could really mean that the session's working folder was gone. The terminal running the Remote Control server, `claude remote-control`, didn't identify the folder in that case. Starting with v2.1.318, this failure is shown as `Session failed: working folder not found:` with the missing path in quotes.